Claude Desktop v18.57950.1, released on 2026-12-08, bundled Claude Code 2.1.337 and changed what SSH hosts needed for Code sessions: Claude Code 2.1.337 and the SSH helper version that begins with b64ef881a84f. Administrators who install these on SSH hosts themselves, or serve them from their own mirror, had to add both before computers updated. Until they did, updated computers might not start or reach SSH sessions on those hosts. Version 18.57950.0, which some computers got first, had the same Claude Code and SSH helper versions.